**The application-data directory and `~/Claude/` in a full 3P reset**

The application-data directory and the `~/Claude/` user-files folder are both deleted in a full reset of a device's Claude Desktop on third-party (3P) state. Two warnings apply. Conversation history that exists only on the device is gone for good once deleted; only SSH remote sessions and earlier exports or copies exist elsewhere. And if standard Claude Desktop also runs on the device, its files in `~/Claude/` are removed as well.